`sandbox_path` is a resource type accepted in the `resources` array of Create Session (Amazon Bedrock), the beta Claude Managed Agents endpoint at `POST /anthropic/v1/sessions`. An entry of this type points the agent to a folder or file that the session's sandbox already holds. It mounts nothing, and the service does not check whether the path exists. The session's agent must have the `read` tool enabled. This request fragment points the agent at a folder:

```json
"resources": [
  { "type": "sandbox_path", "path": "/opt/reference" }
]
```